**Which token creates and deletes Claude Code self-hosted environments over the API? Can I save it as a CI secret?**

The admin token, `$ADMIN_TOKEN` in scripts, is a claude.ai OAuth access token for an account holding an Owner role. Run `claude auth login` with that account, then read the current access token from where Claude Code stored it. That's the OS keychain on macOS, or `~/.claude/.credentials.json` on Linux, Windows, and macOS hosts whose Keychain can't be written.

Don't save a copy. The CLI rotates the access token, and the refresh-token grant behind it is capped at 30 days from the initial login, so read the token fresh on every run. Self-hosted environments are in public beta on Team and Enterprise plans.